A restaurant feedback app builds a weekly digest of customer comments from a database query, ending up with one long PHP string. To get it to Claude as a file, the developer writes the string to a scratch file, reopens it, uploads it and cleans up.

The disk round trip can go. For content already in memory, the Anthropic PHP SDK offers `FileParam::fromString()`, which prepares an upload to the Claude Files API from three things: the contents, a filename and a content type.

```php
use Anthropic\Core\FileParam;

$file = $client->files->upload(
    file: FileParam::fromString($content, 'name.txt', contentType: 'text/plain'),
);
```

`$content` holds the digest and `'name.txt'` is the filename given to the upload. The Files API is out of beta, so on SDK 0.43.0 or later the call goes through `$client->files` with no beta header.